Dana's remote Model Context Protocol (MCP) server supports several protocol extensions, and she wants clients to know before they connect. The server's published description has no field for this, so she plans to slip the list into its free-form metadata area.

That workaround goes against the design. Under SEP-2127 (created 2026-01-21), an MCP Server Card is a static document describing a remote MCP server, and its optional namespaced `_meta` field is for non-standard metadata, such as a vendor's installation hints. `_meta` is not used to advertise MCP capabilities or negotiated extension support, and it is not a substitute for standardized capability or extension fields.

Dana leaves the list out of the card. Clients learn which capabilities and extensions her server offers through live protocol negotiation, since those can depend on the client, identity, configuration and deployment state.